**Architecture review next week. What are the options for where Claude's tool-calling code actually runs?**

There are three. Programmatic tool calling, where Claude writes code that invokes your tools, is a general pattern and not tied to one host.

- **Client-side direct execution:** your application runs Claude's code locally, outside any sandbox.
- **Self-managed sandboxed execution:** the code runs in a restricted container that you build and operate.
- **Anthropic-managed execution:** Anthropic runs the container, the code, and the secure tool call communication.

The first two live on your own infrastructure. The managed option requires a supported platform and model plus the code execution tool at `code_execution_20260120` or later. It is offered through the Messages API and is not available in Managed Agents.